Reporting of Pregnancy, section 8.3.9 of the clinical protocol template in Anthropic's clinical-trial-protocol skill, asks for the study's pregnancy-related policy and procedure. Writers include appropriate mechanisms for reporting to the Data Coordinating Center (DCC) or NIH, the IND or IDE sponsor, study leadership, the Institutional Review Board (IRB) and regulatory agencies. They also provide appropriate modifications to study procedures, for example discontinuing the study intervention while continuing safety follow-up, and requesting permission to follow pregnant women to pregnancy outcome.